Plaid Developer Tools is a plugin listed in the Claude marketplace on claude.com, at the address claude.com/marketplace/plugins/plaid. Its listing sums up its purpose in one line: "Monitor, debug, and optimize your Plaid integration." The plugin therefore addresses three jobs around a Plaid integration, namely monitoring it, debugging it and optimizing it. The listing page also carries an "Add to Claude" link.